`ref` is an optional body parameter (string or null) of Validate Plugin Marketplace Repository in the Plugins API for Claude Enterprise organizations. It names either a branch, whose tip is validated, or a commit, given as its full 40-character SHA:

```json
{"repository_url": "https://github.com/example-org/example-marketplace", "ref": "main"}
```

Without `ref`, the endpoint reads the branch a synchronization into claude.ai would read, usually the repository's default branch. If that branch is not the default, the report's `ref` says which one was read.